**After configuring Claude Platform on AWS, does every `ant` subcommand actually go through AWS? I'm mostly worried about `ant apply`, which our CI uses to sync agent files.**

`ant apply` is covered. Once Anthropic's `ant` CLI is set up for Claude Platform on AWS, for example with `AWS_REGION` and `ANTHROPIC_AWS_WORKSPACE_ID`, its commands go to the AWS gateway, and that includes `ant apply`.

Check your version first. AWS support needs `ant` 1.42.0 or later, and using `ant apply` on AWS needs a newer release than that, so a CI image pinned at 1.42.0 won't be enough for your sync step.

One subcommand is an exception: `ant beta:worker` doesn't read the AWS settings, so configuring them has no effect on it.